**Q: I maintain coverage models on several stocks. I assume the `model-builder` component in Claude's Model Builder plugin is the right tool for refreshing them?**

That assumption is mistaken. The description of `model-builder` says it is not for updating an existing coverage model. It is meant for cases where you need a clean model from scratch. Given a ticker and an assumption set, it builds the model live in Excel. The component handles four types: DCF (Discounted Cash Flow), LBO (Leveraged Buyout), three-statement and trading-comps models. Starting a new model on a company from its ticker fits that purpose, while refreshing the models you already maintain does not.